A platform client in the Claude SDKs never sends a first-party credential to the platform's host. The credentials named in the rule are `ANTHROPIC_API_KEY`, `ANTHROPIC_AUTH_TOKEN` and a profile. The rule is shared by the Claude SDKs and appears in the CLAUDE.md file of anthropics/anthropic-sdk-typescript, a repository whose platform clients are the separately released packages in `packages/{aws,bedrock,foundry,google-cloud,vertex}-sdk`.